**Capacity, fair access and your Claude allowance**

Managing capacity and keeping access fair for every user are the reasons Anthropic gives for reserving the right to change how much people can use Claude. It might, for example, apply weekly and monthly caps, or restrict usage of models and features. These changes to Claude's usage limits are made at Anthropic's discretion, and uninterrupted service is not something Anthropic guarantees.